# Multiplayer AI at Carvana

At the online car retailer Carvana, "multiplayer" AI means AI that works inside Slack, where an entire team can watch it and jump in. Carvana built two bots of this kind itself before replacing them with Claude Tag, an AI agent backed by Anthropic's hosting and infrastructure.

Its early use centered on triage, the work of investigating alerts and reported issues. One effect, according to Anthropic's Carvana case study, was a change in how people behaved. Employees had filed issues before Claude Tag existed at the company, yet afterward they raised far more of them, knowing that Claude Tag would take up each one and move it toward a fix.

The case study presents the next frontier for AI coding assistants as something larger than triage. When it was written, half a dozen teams inside Carvana were building multiplayer flows on top of Claude Tag. Alex Devkar, Carvana's SVP of Engineering and Analytics, described the direction: "This evolution is a more collaborative environment where product managers and engineers can move from identifying a bug or proposing an idea to developing and shipping a solution together."

Two features stand out in Devkar's description. First, the participants include product managers as well as engineers. Second, the work starts where people already talk to each other. In his words, "That work can begin in the tools where teams already collaborate, without every step requiring someone to open a code editor. That's the key in a multiplayer environment."

An existing Carvana practice shows a small version of this pattern. Engineers on the retail science team ask Claude Tag to open a pull request from its root-cause analysis, so a bug fix becomes one more message in the same Slack thread.